A 15% drop in compaction events was reported by a customer whose users load large PDFs, datasets, and images. Those uploads had once forced it to compact, or condense, context right away. The customer said its agents now "hold it all and run for hours without forgetting what they read on page one." It credited the 1M context window of Claude Opus 4.6, and Anthropic quoted it when that window became generally available.